**Questions about errors when updating Claude Tag credentials**

These answers concern Bundle credentials in the Claude Tag API, a beta available only to Claude Enterprise organizations.

*Why did my update return `400` with `credential_auth_required`?*
It left out the secret while doing something that demands it. Two kinds of change do: widening what the credential matches, for instance by adding or replacing a host, and altering a setting inside `auth`, such as `scope` or `token_endpoint`.

*What counts as the secret?*
That depends on the credential's type.

| Type | Send in `auth` |
| --- | --- |
| `bearer` | `headers`, listing every header with its value |
| `basic` | `username` and `password` |
| `gcp_service_account_key` | `key` |
| `oauth2_jwt_bearer` | `private_key` |

*What happens to the stored secret?*
The value you send takes its place. A `bearer` update must therefore repeat all headers, including unchanged ones.

*I included the secret, so why do I get `409`?*
The change would create a forbidden overlap in the Bundle. Either another credential that isn't read-only has exactly the same hosts and path prefixes, in whatever order, or a read-only credential already covers one of the hosts. A read-only credential is one this API can read but can't update or delete, and the host conflict stands regardless of paths. Adding a new credential is subject to the same `409` check.

*Does every update need the secret?*
No. One that only changes `display_name` neither widens matching nor touches an `auth` setting.